**New to this. What's the simplest step to get Claude Code Action working straight against Anthropic's API?**

Add a step to your GitHub workflow that uses `anthropics/claude-code-action@v1` and pass your key through the `anthropic_api_key` input. The direct Anthropic API is the default authentication method for Claude Code Action, and the documented example for it sets no cloud provider input:

```yaml
- uses: anthropics/claude-code-action@v1
  with:
    anthropic_api_key: ${{ secrets.ANTHROPIC_API_KEY }}
    # ... other inputs
```

Here the key is read from a secret named `ANTHROPIC_API_KEY` rather than written into the workflow file. The comment marks where any other inputs for the action would go.